A freelance photographer finds a pediatrician through the Vital Care Finder plugin in Claude, sees that the doctor matches his insurance plan, and wonders whether his daughter's visit is now scheduled and paid for. It is neither. Vital Care Finder does not book appointments, and it does not guarantee insurance coverage, even when a provider shows an insurance match. Its marketplace listing directs users to "Confirm availability, network status, and benefits with the provider and insurer." In practice, the photographer checks three things with the practice and his insurance company: whether the doctor has an opening, whether the doctor is in his plan's network, and what his plan's benefits cover for the visit.